# A fold from start to finish

This is the order of work in `skill/steps/03-fold.md`, step 3 of the skill in Anthropic's single-agent-loop-kit. The step applies to one subagent at a time, for a subagent with the verdict `fold`: its knowledge becomes a skill, its API calls become tools for the main agent to call directly, and its route is removed.

**Before any edit.** The coverage script runs for that subagent and for any subagent sharing a tool with it.

```bash
python3 <skill folder>/scripts/chain_coverage.py <traces file> .claude/hillclimb/<flow> baseline --exclude <router> --agent <name>
```

Every chain it reports must have a baseline task that runs the full chain and grades the end.

**Drafting.** The skill begins from `templates/skill-template.md`, with `/skill-creator` available to draft and check it. Each tool begins from `templates/tool_spec.md`.

**Wiring in.** The main agent receives the new tools, and the skill goes where skills are loaded from. A harness without on-demand loading gets it now: skill names and descriptions in the system prompt, plus a `load_skill` tool returning the body, as `templates/skill_loader.py` shows in about forty lines.

**Cutting the route.** The subagent's route and the router's rules about it are deleted. The system prompt should shrink at this point, and text that seems to need adding probably belongs in the skill.

**Counting tools.** Past about 30 to 50 tool definitions on the main agent, the less common ones are deferred behind tool search.

**Waiting on the decision.** The subagent's code and prompt remain in the repo, unused, until the person says keep. Its route is already gone, so the scored variant matches the system that would be kept.